Aisha, a security engineer at a retailer, keeps a spreadsheet of approved MCP endpoints and emails it to developers, hoping they connect only to those addresses. Nothing enforces it. Her company uses Claude Desktop on 3P.

The `allowedPluginMcpServers` key turns that list into policy for Code sessions. Once it is set, MCP servers bundled in marketplace plugins, or in plugins that users install themselves, connect only when their URL matches one of the entries. The session also stops loading servers that users define on Claude Code's side, whether in `~/.claude.json`, a project's `.mcp.json`, or through `claude mcp add`.

Aisha should know two limits. Local (stdio) servers from those plugins are never admitted. And because the key is supplied as managed policy, a separately deployed Claude Code policy can replace it.